Automatic caching is the Claude API option that places prompt cache breakpoints without the developer choosing them. The alternative for an existing integration is the Claude API skill bundled with Claude Code, which adds caching from one prompt:

```text
/claude-api add prompt caching to this integration
```

When Anthropic ran the skill on the code behind its caching measurements, it set three breakpoints: one on the system block and one on each of the two most recent user turns.